The Tinydot plugin for Claude bundles three kinds of components for working on tinydot sites. Its connector, also called Tinydot, connects to `mcp.tinydot.com`. Two skills come with it, named `tinydot-content` and `tinydot-sites`. It also supplies six slash commands: `/customize`, `/draft`, `/edit`, `/import`, `/review` and `/sites`.